**Self-test: three calls to the Rate Limits API in Python**

Each problem describes a need. Write the Python SDK call for Claude Platform's Rate Limits API, then compare with the answer. All answers assume this client, which reads an Admin API key from `ANTHROPIC_API_KEY`:

```python
client = anthropic.Anthropic()
```

**Problem 1.** A capacity report must show every limiter for every group at the organization level, however many pages the result spans.

```python
for entry in client.organization.rate_limits.list():
    print(entry.group.type, entry.models)
    for limit in entry.limits:
        print(limit.type, limit.value)
```

No pagination code is required, because iteration fetches later pages automatically. The entry supplies `group.type`, `models` and `limits`, and each limit supplies `type` and `value`.

**Problem 2.** An engineer cares only about the organization limits covering Claude Opus 4.8.

```python
rate_limits = client.organization.rate_limits.list(model="claude-opus-4-8")
```

The `model` argument takes any model ID or alias and narrows the result to the one entry whose group contains it.

**Problem 3.** The same engineer now asks which overrides workspace `wrkspc_01JwQvzr7rXLA5AGx3HKfFUJ` stores for that model.

```python
rate_limits = client.organization.workspaces.rate_limits.list(
    "wrkspc_01JwQvzr7rXLA5AGx3HKfFUJ"
)

for entry in rate_limits:
    if entry.models and "claude-opus-4-8" in entry.models:
        for limit in entry.limits:
            print(limit.type, limit.value)
```

The trap is reusing `model=` from Problem 2. The workspace endpoint doesn't accept that parameter, so the filtering happens in your own code against `entry.models`. Two other details earn marks: the method lives under `client.organization.workspaces.rate_limits`, and the workspace ID is passed positionally. This loop also retrieves more pages by itself.